Most questions to an appliance-repair assistant are answered from a long system prompt full of service notes. When a technician mentions a part number, the app enables live lookup on the web for that request only, and it asks for source references only on some answers. On those turns the long prompt gets reprocessed.

Both switches affect prompt caching in the Claude API. The cache is a prefix ordered `tools` → `system` → `messages`, and toggling web search or citations, in either direction, invalidates the system cache and the messages cache, the two levels after `tools`.

Flipping either setting per turn means losing the cached service notes and the cached conversation each time. Choosing the web search and citations settings at the start of a repair session and holding them steady avoids that invalidation.